Before approving a new add-on for her company's marketing team, an operations manager wants to know who built it and whether anyone has confirmed who that developer is. The add-on in question is Microsoft Ads Optimizer, a plugin in the Claude marketplace that audits Microsoft Advertising (Bing Ads) campaigns. Its listing names Automations.app as the maker and shows the developer tier as Verified. Verified plugins come from developers whose identity Anthropic has verified, so the tier tells her that Anthropic has confirmed the identity of Automations.app. The statement concerns the developer's identity. For her records, she also notes the two categories under which the plugin is listed: Marketing and APIs.